**Q: I just set up a user profile and went looking for a way to create its Google data controls. I can't find one. What am I missing?**

There is nothing to create. In the Claude API's beta user profiles feature, every user profile has exactly one `BetaGoogleManagedDataControls` object. It holds that profile's encryption key and storage bucket settings for Claude on Google Cloud's Agent Platform. You can read the object and you can update it, but creating or deleting it is not possible. To change the settings, send a request to `POST /v1/user_profiles/{user_profile_id}/providers/google/data_controls`. If you want a control gone, turn it off by setting its `type` to `"disabled"`, which also removes every region's key or bucket; the object itself remains.